`user_profile.program_status_updated` is an event type in the Claude API's beta webhooks, and its data object is `BetaWebhookUserProfileProgramStatusUpdatedEventData`. Besides `type`, it has three string fields: `user_profile_id`, the ID of the user profile that triggered the event, `organization_id`, and `id`. The `id` field is deprecated in favor of the field named for the resource, `user_profile_id`.

```json
{
  "type": "user_profile.program_status_updated",
  "organization_id": "<organization ID>",
  "user_profile_id": "<user profile ID>",
  "id": "<user profile ID, deprecated field>"
}
```